**Worked Example: How Claude Processes "What is quantum computing?"**

After Google Cloud's Vertex AI receives a request, Claude takes the input through four stages: Tokenization, Embedding, Contextualization and Generation. This example follows one question through all four.

**Tokenization.** The text is broken into smaller chunks called tokens: "What", "is", "quantum", "computing" and "?". A token can be a whole word, part of a word, a space or a symbol. Treating each word as one token is a convenient simplification.

**Embedding.** Each token becomes an embedding, a long list of numbers such as -0.34 and 0.87. The list represents all the possible meanings of the word, like a definition written in numbers. At this point "quantum" could relate to physics, relate to computing or simply mean "very small".

**Contextualization.** Every embedding is adjusted according to its neighbors, which highlights the meaning that makes the most sense. The surrounding words settle which sense of "quantum" is intended.

**Generation.** The contextualized embeddings pass through an output layer that assigns a probability to each possible next word. An illustrative set looks like this:

| Next word | Probability |
|---|---|
| Quantum | 30% |
| Great | 23% |
| Are | 19% |
| What | 10% |
| This | 10% |
| To | 8% |

"Quantum" leads, but Claude does not always take the top candidate. It mixes probability with randomness so that responses come out more natural and varied.

Only one word has been chosen so far. Claude appends it to the sequence and runs the entire process again to pick the word after it.